A shipping coordinator types the part number printed in her ERP screen, `PN-4471-B`, into the plant's combined dataset and expects a hit, even though the data was cleaned up for matching. The first of two hard rules for normalization in the Claude for Manufacturing plugin's `data-consolidate` skill protects that search: "Compare on the normalized form; store and display the original." Normalization means reshaping identifiers, for instance by collapsing punctuation, so that records from different systems can be joined. The consolidated dataset carries each source system's own identifier verbatim alongside the normalized key, and the skill's join-keys reference tells Claude never to overwrite a source identifier with a normalized one. The reason given is that plant staff searching in their own vocabulary must find the record.